An amateur-telescope firmware team has edited its review prompt, and the reports from Claude Opus 4.8 are now twice as long. One engineer calls that progress. Another points out that a longer report could simply hold more noise.

Measurement settles the argument. The way to confirm a gain from a revised Claude Opus 4.8 code-review prompt is to iterate on it against a subset of the team's evals or test cases and watch recall or F1 score. Recall is the share of real bugs that get reported. F1 combines recall with precision, the share of reports that are real bugs.

The team pulls twenty-five past changes with known tracking and motor-control bugs, runs the old and new prompts over them, and compares the scores. Each further edit to the prompt gets the same run before it is adopted.